A head of technology at a regional lender has been told to bring a plan for AI to the next leadership meeting, and she wants a single document that describes the tools, shows what other firms have done, and lays out steps to follow. On May 5, 2026, Anthropic published an article titled "Deploying Claude across financial services," which introduces a practical deployment guide written to help leaders chart their rollout. The guide covers each Claude product, the pre-built finance agent reference architectures that Anthropic has shipped, examples from customers, and a three-phase adoption playbook. Anthropic describes the guide as an account of how financial services firms are using Claude to compress their most time-consuming work, and the article links to it.